**Reading alerts from an Alertmanager through Grafana**

Seeing alerts as each notification policy groups them takes `GET /api/alertmanager/{am}/api/v2/alerts/groups`. Checking an Alertmanager's config and version takes `GET /api/alertmanager/{am}/api/v2/status`. Listing active alerts, optionally with a matcher in `filter` like `alertname="X"` or the parameters `silenced`, `inhibited` and `active`, takes `GET /api/alertmanager/{am}/api/v2/alerts`. In each path, the grafana-api skill of Anthropic's `grafana` plugin explains, `{am}` selects the Alertmanager: `grafana` for the built-in one, or an external Alertmanager's datasource UID.